The sync script behind a real-estate listing writer only ever appends. Whenever SPIRE produces a new signing key, the script adds it to the key list registered with Anthropic and deletes nothing, on the theory that old keys stop working by themselves.

That theory is wrong for a Workload Identity Federation issuer with an inline JSON Web Key Set (JWKS). A stale key left in the inline JWKS remains trusted indefinitely. The script needs two steps per rotation, in order. It adds the new key before workloads start presenting tokens (JWT-SVIDs) signed with it, and it removes a superseded key once the tokens signed with that key have expired.

Rotation is frequent. SPIRE by default rotates JWT signing keys on the same schedule as its CA, set by `ca_ttl`, which is 24 hours.